# The three layers of a workflow run in Claude Managed Agents

Dynamic workflows, a beta feature of Claude Managed Agents (header `managed-agents-2026-04-01`), gives an agent the ability to write workflows and start runs. The workflow is the program, written to run many agents and combine their results. Executing it once produces a workflow run, which has three layers.

**The outer layer is the run.** The session's agent writes the program and starts the run, and the server carries it out in the background. On the session's event stream, `workflow_run.created` shows the run's name, description, and phases as it starts.

**The middle layer is phases.** A workflow can divide its work into named stages. One example has two: "Read the contracts" and "Reconcile the findings." Phase events on the stream let you track progress through them.

**The inner layer is agent threads.** In the first phase of the example, the program fans out, meaning that it runs many agents at the same time. Here three agents read contracts. The server creates their session threads as the workflow needs them.

Work moves between the layers in a set order. The program collects what the three readers return and passes it on to the agent in the second phase. Files offer another path, since all agents of a run work with the same files in the session's sandbox.

Once the run ends, the session's agent gets a turn to read what happened, and it can answer you or start another run. There are cases in which that turn is delayed or does not come.